**Diagnosing an agent that wastes steps**

An agent that tries one approach after another before succeeding may be working from vague instructions. One that does irrelevant work may be obeying instructions that were not meant for the task at hand. A long list of choices with no clear default is a third frequent reason for lost time. To spot these problems while improving an Agent Skill, authors look beyond the final output and read the execution traces.